`McpServer` is the high-level API in the Model Context Protocol (MCP) TypeScript SDK. The reference implementation of SEP-2106, an MCP proposal created on 2026-01-06 and now Final, updated `McpServer` to support array and primitive `outputSchema`, the schema that a tool declares for its structured result. The change is on the branch `olaservo/typescript-sdk@sep-834-v1x` and in the npm package `@olaservo/mcp-sdk@1.25.2-sep834.4`. A server that returns arrays or primitives in `structuredContent`, the result field, must also send a `TextContent` block with the serialized JSON to remain interoperable with older clients.